Zero formula errors is the bar a Discounted Cash Flow workbook must clear before delivery: no #REF!, #DIV/0!, #VALUE! or similar results. For a standalone .xlsx file, Claude reaches that bar by running the recalculation script and correcting every error until it reports a status of "success":

```
python recalc.py model.xlsx 30
```

The instruction appears among the critical constraints of the dcf-model skill in Anthropic's financial-services repository.